**Q: Hi! While testing my first Sign in with Claude integration, I removed my app from my own account in the claude.ai settings, just to see what happens. Now refreshing fails with `invalid_grant`. Did I break my client setup?**

Your unlink explains it. Removing an app under **Settings > Account > External apps you signed in to with Claude** ends the sign-in connection, the lasting link that lets the app refresh tokens. The refresh token stops working at once, so the next refresh returns `invalid_grant`.

You can't reverse the unlink. Sign in again and approve offline access, and Anthropic makes a new connection. Your `sub` stays the same, and unlinking doesn't block you from signing in. Real users can trigger the same error this way, so treat them as signed out when it appears. Sign in with Claude is currently in beta.